Subscribers to a market-research service complain that its industry briefs, drafted through the Claude API, read like slide fragments. When more control over Markdown is needed, give Claude detailed, explicit guidance:

````text
<avoid_excessive_markdown_and_bullet_points>
When writing reports, documents, technical explanations, analyses, or any long-form
content, write in clear, flowing prose using complete paragraphs and sentences. Use
standard paragraph breaks for organization and reserve markdown primarily for `inline
code`, code blocks (```...```), and simple headings (## and ###). Avoid using **bold**
and *italics*.

DO NOT use ordered lists (1. ...) or unordered lists (*) unless: a) you're presenting
truly discrete items where a list format is the best option, or b) the user explicitly
requests a list or ranking

Instead of listing items with bullets or numbers, incorporate them naturally into
sentences. This guidance applies especially to technical writing. Using prose instead of
excessive formatting will improve user satisfaction. NEVER output a series of overly
short bullet points.

Your goal is readable, flowing text that guides the reader naturally through ideas
rather than fragmenting information into isolated points.
</avoid_excessive_markdown_and_bullet_points>
````

Inline code, code blocks and simple headings stay available, and lists remain allowed for truly discrete items or on request. Depending on the model, a prompt this strict can suppress structure the content needs. On Claude Fable 5.1, which already formats sparingly, remove it or use a shorter rule. Claude Sonnet 5.6 follows formatting instructions very closely, so drop the anti-list rules there if lists are wanted.